**The life of an `ant` access token**

CLI sign-in is the Claude API's method for code that runs on your own computer, and it centers on one object: a short-lived access token.

The token begins with two actions. You install the `ant` CLI, then run `ant auth login` and complete the sign-in in the browser that opens. The CLI saves the token on that machine. It is scoped to the workspace you chose, and requests that carry it act as you.

How the token reaches a request depends on the tool. The CLI locates it unaided. So does a Claude SDK client built with no arguments; in Java, `fromEnv()` does this. One exception matters: when `ANTHROPIC_API_KEY` is set, the SDK and the CLI use that key and don't look for a CLI sign-in. With cURL, you supply the token yourself, in a header option on each request:

```bash
-H "Authorization: Bearer $(ant auth print-credentials --access-token)"
```

The embedded command also handles expiry. Whenever `ant auth print-credentials` runs and finds the token expired or close to it, it renews the token before anything else. Renewal can fail, in which case the command prints a warning and the remedy is another `ant auth login`.

At no point in this cycle does anyone make a key, paste one, or schedule a rotation. Workload Identity Federation (for CI, servers, and clusters with an identity provider) and App Attest (for iOS and macOS apps) share that property, since they also give code short-lived tokens for a single workspace.